Beatriz built a mod, an extension that customizes Claude Code, and wants to pass it to her coworkers. While developing it she pasted an API key into one of its files for testing, and she can no longer remember which file or whether she removed it.

The built-in `plugin-authoring` skill in Claude Code helps with sharing mods, and version 2.1.300, released October 14, 2026, improved that process. Claude scans a mod's files for keys before opening them. It also asks before scanning a folder outside the project.

Beatriz keeps her mod in a separate folder in her home directory, outside the project she has open. When she asks Claude to help share it, she can expect Claude to ask first, and once she agrees, the scan for keys happens before Claude opens the files.